**Virtual machines as an isolation boundary for agents**

A virtual machine (VM) provides hardware-level isolation through CPU virtualization extensions. When Claude Code or an Agent SDK application runs inside one, the VM has its own kernel, which creates a strong boundary: a vulnerability in the guest kernel doesn't directly compromise the host. A VM is not automatically more secure than alternatives such as gVisor, however. Its security depends heavily on the hypervisor and on the device emulation code.